**Keeping data readable when you replace a CMEK key policy on AWS KMS**

Data already encrypted under a customer-managed encryption key (CMEK) must stay decryptable by Anthropic after the AWS KMS key policy is replaced. To ensure that, include a decrypt statement in the new policy and fill its `StringEquals` array with compartment IDs for all workspaces attached to the key, both current and past ones.

```json
{
  "Sid": "AllowAnthropicCMEKDecryptExistingData",
  "Effect": "Allow",
  "Principal": {
    "AWS": "arn:aws:iam::915198916910:role/anthropic-cmek-client-us"
  },
  "Action": "kms:Decrypt",
  "Resource": "*",
  "Condition": {
    "StringEquals": {
      "kms:EncryptionContext:anthropic:compartment_uuid": ["<COMPARTMENT_UUID>"]
    }
  }
}
```

The statement carries the Sid `AllowAnthropicCMEKDecryptExistingData`.